**Two panes, one stream: routing summary left and answer right**

*Q: My UI has a reasoning pane and an answer pane. I assumed every Claude delta stores its string in the same attribute. How do I route them in Python?*

The attribute changes with the delta type. In a Claude API stream with `display` set to `"summarized"`, a `thinking_delta` holds summary text in `delta.thinking`, and a `text_delta` holds answer text in `delta.text`. Branch on `delta.type` first, then read the matching field:

```python
if event.type == "content_block_delta":
    delta = event.delta
    match delta.type:
        case "thinking_delta":
            reasoning_parts.append(delta.thinking)
        case "text_delta":
            answer_parts.append(delta.text)
```

Here the two lists feed your panes. The reasoning list can stay empty, since Claude sometimes skips thinking.